Moderation by a host and co-host, supported by a queue of raised hands, is one half of an Android scenario for the Zoom Video SDK. The other half concerns the participant tiles, which the app updates in response to events. Together these make up the creator live session app, one of five scenarios that the Zoom plugin for Claude lists in its Android Video SDK guide in Anthropic's knowledge-work-plugins repository.